A school timetabling vendor has a Python helper that stamps shared options onto every tool definition. A reviewer asks whether the helper must skip the tool that lets the fast model consult a stronger one, and whether its `cache_control` option already caches that stronger model's reading.

The tool in question is the advisor tool on the Messages API (beta, header `advisor-tool-2026-03-01`). It accepts the generic properties available on any tool definition: `cache_control`, `allowed_callers`, `defer_loading` and `strict`. Those four need no special exclusion.

The second answer is no. `cache_control` is the generic property, while caching of the advisor model's own transcript is switched on or off by a separate, advisor-specific parameter named `caching`, which is off (`null`) by default:

```python
advisor_tool = {
    "type": "advisor_20260301",
    "name": "advisor",
    "model": "claude-opus-5-6",
    "caching": {"type": "ephemeral", "ttl": "5m"},
}
```

Its `ttl` is either `"5m"` or `"1h"`.